`claude auto-mode defaults` prints the `environment`, `allow`, `soft_deny` and `hard_deny` rules built into Claude Code for auto mode, the mode in which a classifier reviews tool calls. One caveat applies: while `/status` in auto mode shows `Auto mode server` as `Enabled`, the server's built-in rules can differ from what this command prints, and none of the `claude auto-mode` subcommands will print the server's rules.

```bash
claude auto-mode defaults
```